Filing guides and local court rules are the second category of seed document in the `cold-start-interview` skill of the legal-clinic plugin, published in anthropics/claude-for-legal. The interview describes them as anything that tells students how to format a caption, where to file, or what the local judge wants. From them the skill has Claude extract caption format, service requirements and local motion practice quirks. The plugin's `/draft` command, which produces first drafts of documents, then applies those details, with the stated aim that drafts be "jurisdictionally correct from the start."